**My Claude Code subagent hit a rate limit halfway through while I was waiting on it. Is everything it did thrown away?**

That depends on what it had written. A foreground subagent, meaning one that blocks the main conversation until it completes, can be cut off by a rate limit, an overload, or a server error. If it had already produced text output, the Agent tool hands that partial output back to Claude, along with a note that the subagent was cut off and didn't finish its task.

If the subagent had produced nothing, or had only made tool calls, it fails with this message, followed by the error detail:

```text
Agent terminated early due to an API error
```